**Checking a local MCP server before setting up a tunnel**

A developer can see how a Claude client treats a lazy-authentication MCP server, which postpones sign-in until a protected tool runs, while it is still on `localhost`. The expected sign of success is the line `authtest: http://localhost:3000/mcp (HTTP) - ✔ Connected`, reached without signing in. The client that makes this possible is Claude Code, which reaches local servers directly once it is installed and signed in. These commands add the server, check it, and clean up afterward:

```bash
claude mcp add --transport http authtest http://localhost:3000/mcp
claude mcp list
claude mcp remove authtest
```